Beating one setting of one model is not enough to justify a second Claude model in a design. The bar is the single model's entire curve of score against spend. To learn that curve, run the current model across its effort levels, which is where most workloads find their answer. If a shortfall persists, work out what the stronger model costs by itself at low effort. Only a design that clears this bar should be built as a multimodel pairing, such as an advisor or an orchestrator.